A game studio generates full dialogue scripts in batch jobs on Claude Sonnet 5.5. Some scripts reach about 250,000 tokens, and the studio's pipeline expects each one from a single turn. The rest of the company is adopting Claude Opus 5.6, and the developer must decide whether this job follows.

It should stay on its current model. The job depends on extended batch output: the `output-300k-2026-03-24` beta header raises the batch `max_tokens` cap to 300,000 on Claude Opus 5.5, Claude Opus 5, Claude Opus 4.8, Claude Opus 4.7, Claude Opus 4.6, Claude Sonnet 5.5, and Claude Sonnet 5.

Claude Opus 5.6 returns an error for a batch request with `max_tokens` above 128,000, even with the header. The long scripts remain on Claude Sonnet 5.5, while batch jobs that request 128,000 tokens or fewer can move.